On her first day at a travel startup, a junior designer is told that the team's Claude setup has shortcuts for common design jobs. She wants a list of which ones she can trigger herself.

The team uses the Design plugin from anthropics/knowledge-work-plugins, which provides six slash commands. These are explicit workflows, meaning that she invokes one by typing it:

- `/critique` gives structured design feedback.
- `/design-system` audits, documents or extends a design system.
- `/handoff` generates developer handoff specs.
- `/ux-copy` writes or reviews UX copy.
- `/accessibility` runs an accessibility audit.
- `/research-synthesis` synthesizes user research into actionable insights.

To have a booking screen reviewed, for example, she types `/critique` and shares a Figma link, a screenshot or a description of the design.